**Q: What's the decision tree when a scheduled deployment quits launching sessions on self-hosted Claude Managed Agents?**

Begin with the scheduled deployment's runs and look for an error. What you do next follows from its state:

* **Paused:** The person who created it fixes the error and unpauses it.
* **Archived:** Create a new scheduled deployment that uses an active agent.
* **Active:** Fix the error shown in the runs. The schedule keeps firing in this state, but each run fails until the error is fixed.

When the runs show no error at all, consider two other causes: servers that were busy or down, which produces late and skipped runs, and a server that uses your own authorization service, where schedules don't run.